**Avoiding a gap in the Claude content record**

An organization that lets members into Claude Enterprise and switches on recording some days later ends up with a gap. For the period from first access until recording starts, no content record exists, so a later question about what was said in those conversations has no evidence to draw on. Administrators avoid the gap by sequencing the rollout so that visibility comes before member access. Visibility is the name for three pieces: the Compliance API, which records conversation content, OpenTelemetry, and retention.